**Env var for the Foundry API key in the Anthropic Python SDK? Don't want to paste the key into my script.**

It is `ANTHROPIC_FOUNDRY_API_KEY`. The `AnthropicFoundry` class, which is the Python SDK's client for Foundry, has an `api_key` argument that defaults to the value of that environment variable. With the variable set, you can leave the argument out and name only your Foundry resource:

```python
from anthropic import AnthropicFoundry

client = AnthropicFoundry(
    resource="my-resource",
)
```

Passing the key directly, as in `AnthropicFoundry(api_key="...", resource="my-resource")`, is the other way to supply it. Note the word `FOUNDRY` in the middle of the variable name when you set it.